A recipe scaling service takes the first item of each Claude response and treats it as the converted ingredient list. After the developer turned on reasoning, the first item was no longer the list.

With thinking (Claude's internal reasoning) enabled, the Claude API places one or more thinking blocks before the final text block. Go code should tell them apart by type. In the Anthropic Go SDK, loop over `resp.Content` and switch on `block.AsAny()`:

```go
for _, block := range resp.Content {
    switch b := block.AsAny().(type) {
    case anthropic.ThinkingBlock:
        fmt.Println("[thinking]", b.Thinking)
    case anthropic.TextBlock:
        fmt.Println(b.Text)
    }
}
```

The reasoning is in `b.Thinking` and the ingredient list is in `b.Text`. On Fable 5/5.1/5.2, Mythos 5/5.1/5.2, Opus 4.7+ and Sonnet 5+, `b.Thinking` is empty unless the request set `Display: anthropic.ThinkingConfigAdaptiveDisplaySummarized` on `ThinkingConfigAdaptiveParam`.